**Watching and redirecting a running Cowork task**

During a multi-step job such as vendor onboarding, you may want to see which files Claude has open and which step it has reached. Spotting a problem midway does not mean waiting for the end, since the work can be steered as it runs. In Cowork, the view that gives you this step-by-step visibility is the progress panel.